The `status` object of a Claude Academy enrollment (one member's record in one of Anthropic's courses) settles whether the course is finished: its `type` is `completed`. For a finished course the Admin API's example also includes `completed_at`:

```json
"status": {
  "type": "completed",
  "completed_at": "2026-10-08T18:04:00Z"
}
```

A badge is no substitute for this check. Some courses have none, and an issued badge can be deleted or revoked. Enrollments are readable by Claude Enterprise organizations that don't have HIPAA readiness enabled.